**Q: I want to import a 400 kB handbook, plus roughly 15,000 short snippets, into one Claude Managed Agents memory store. Any ceilings I'll hit?**

Both of them. In Managed Agents memory stores (beta), an individual memory, meaning one text document at one path, is capped at 100 kB, which is around 25k tokens. The 400 kB handbook is too big for a single memory and has to be divided.

A store also tops out at 10,000 memories, so 15,000 snippets won't fit as separate memories in one store. The recommended shape is many small, focused files over a few large ones. Break the handbook up by topic, and cut or combine closely related snippets until the count is within 10,000, keeping every memory inside the 100 kB cap.